Customers of a permit-filing service prepay for each job, so its backend must quote a price before the agent starts clicking through municipal websites and then settle up afterward. The developer hard-coded 6,600 tokens as the setup cost, and the ledger is always slightly off.

That number is an approximation. The published overheads for Claude's browser use toolset (`browser_toolset_20260801`, about 6,600 input tokens) and computer use toolset (`computer_toolset_20260801`, about 4,500) are rough figures for default members, and they shift with the model and with which members are enabled.

Claude Platform offers a better source for each step. For the quote, the token counting endpoint estimates the count before the request is sent. For settlement, the `usage` object in the response reports the exact count for that request, and the ledger should record that value.